**Q: I added `agent_toolset_20260401` just so my agent could search files. Did I hand it more than that?**

Yes, unless you restricted it. In Claude Managed Agents (beta), that toolset enables all eight built-in tools by default: `bash`, `write`, `edit`, `read`, `glob`, `grep`, `web_fetch` and `web_search`.

The file-reading tools you wanted are `read`, `glob` and `grep`. Along with them, the agent got `write` and `edit`, which change files in the sandbox, and `bash`, which runs any command, including requests to allowed hosts. It also got `web_fetch` and `web_search`, which return pages and search results from the web through Anthropic's servers. To cut the list down, set `default_config.enabled` to `false` and enable only the tools the agent needs.